A hospital group's operations chief has spent a year watching small AI trials start and stall. She wants to know whether any large consulting firm has formally teamed up with an AI developer to get past the trial stage.

One such arrangement was announced on August 25, 2026, when Bain & Company and Anthropic made public a global partnership. Its stated aim is to help enterprises move from AI experiments to deployments that produce measurable business results. The two firms bring different things: Anthropic supplies its Claude models, and Bain supplies cross-industry experience in business transformation and AI deployment. The partnership also builds on Bain's own rollout of Claude to its 19,000 employees.